**A settings loader for a Claude Code plugin, from top to bottom**

Anthropic's plugin-dev toolkit, kept in the GitHub repository anthropics/claude-plugins-official, includes a skill called plugin-settings. That skill covers configuration stored in `.claude/plugin-name.local.md` files, which are markdown files with YAML frontmatter (a block of `key: value` lines between two `---` markers at the top). Its parsing-techniques reference closes with a complete bash script for reading such a file, and the reference describes the script as providing "robust settings handling with defaults, validation, and error recovery."

The script opens with a shebang, shell options and a variable that holds the path:

```bash
#!/bin/bash
set -euo pipefail

# Configuration
SETTINGS_FILE=".claude/my-plugin.local.md"
```

From there it moves through four stages. It either applies defaults or parses the file, it validates the values, it exits if the plugin is disabled, and it acts on the settings.

The first stage treats an absent file as a normal case. The script does not stop. It assigns hard-coded values and carries on:

```bash
if [[ ! -f "$SETTINGS_FILE" ]]; then
  # Use defaults
  ENABLED=true
  MODE=standard
  MAX_SIZE=1000000
```

The last stage reports what was loaded and chooses a level of validation. The report goes to stderr through `>&2`, and a `case` statement then selects among three sample modes:

```bash
echo "Configuration loaded: mode=$MODE, max_size=$MAX_SIZE" >&2

case "$MODE" in
  strict)
    # Strict validation
    ;;
  standard)
    # Standard validation
    ;;
  lenient)
    # Lenient validation
    ;;
esac
```

With no settings file on disk, the script logs `mode=standard, max_size=1000000` and enters the `standard` branch. The three branches contain only comments in the sample.